**FAQ: getting access to CMEK**

**What is being switched on?**
Customer-managed encryption keys (CMEK) are an arrangement in which you hold a key in your own cloud key service and Anthropic uses that key to encrypt certain data at rest.

**Does every organization have to use it?**
No. CMEK is optional.

**How does an organization get it enabled?**
An eligible organization contacts its Anthropic account team to have CMEK turned on.

**Who on my team can carry out the setup?**
That depends on the product. Claude Platform requires an Organization Admin, and Claude Platform on AWS requires an Admin. Claude Enterprise accepts either an Owner or a Primary Owner. For Claude Models on Google Cloud (Anthropic managed), the person needs Claude Admin, whose role identifier is `roles/claude.admin`.

**How do I tell whether I'm on Claude Platform on AWS?**
Look at the sidebar in the Claude Console. If it shows **Account managed by AWS**, follow the CMEK setup written for Claude Platform on AWS.

**My key is in AWS KMS anyway. Can't I follow the general AWS KMS instructions?**
Claude Platform on AWS does use AWS KMS, but its setup is described separately. The general AWS KMS instructions are meant for Claude Platform and Claude Enterprise, so the sidebar label, and not only the location of the key, decides which set you follow.

**Is there an API route?**
On Claude Platform, yes: the Admin API can both add an encryption key and attach it.